**Worked example: one pull request through Code Review**

Maya's team uses Code Review, the managed service that reviews GitHub pull requests (PRs) through the Claude GitHub app on Team and Enterprise plans. Their Owner could have set it to run once when a PR opens or on every push to the PR. The Owner picked the third timing option, so a review starts only on request.

Maya opens a PR that changes a shared helper function. When she is ready, she leaves a comment:

```
@claude review
```

A set of review agents analyzes her diff against the whole codebase, not merely the lines she edited. The service removes duplicate findings and ranks what remains. Maya sees two inline comments from Claude on specific lines, each tagged with a severity, each explaining the problem and suggesting a fix. The check run lists them in a summary table.

Her PR has been neither approved nor blocked by the service, and no commit has appeared on her branch. That is the intended behavior: Code Review only posts findings, and the judgment stays with people. Maya edits the helper herself.

Before pushing, she checks her work from her own terminal in Claude Code:

```
/code-review
```

This command performs its own review of her diff, separate from the one posted on the PR. It raises one more point, so she runs it with the flag that applies findings:

```
/code-review --fix
```

The `--fix` flag writes that local review's findings into her working tree. Maya looks over the result and pushes, and a human teammate decides whether the PR should land.